**Q: I have the `.dump.age` file from our self-hosted Claude Managed Agents backup. Is that enough to restore?**

A: No. The file `cma_server-<old-version>.dump.age` is encrypted, so you also need its backup key, `cma-backup.agekey`, which you created along with the backup. Decryption uses the `age` encryption tool, version 1.4.0 or later.

Three other things have to be ready. Prepare the old release's archive and settings, and turn off idle cleanup. Make sure there is disk space for two databases, because your current database stays until you delete it. And if you deploy on Kubernetes, get a database administrator login, which you use to create, rename, and delete databases.